A script that appends a pasted paragraph and then, separately, an instruction about it ends up with two `user` entries side by side. That list can go to the Claude Messages API unchanged. The request is valid, and the two entries count as one turn. Adjacent `assistant` entries get the same treatment, under the rule that consecutive same-role messages are allowed and combined.

```python
messages = []
messages.append({"role": "user", "content": "The meeting moved to Friday."})
messages.append({"role": "user", "content": "Rewrite that more formally."})
```